**Does disabling hooks turn off the status line too?**

*I set `disableAllHooks` to `true` in my Claude Code settings, thinking it only touched hooks. My custom status line vanished right after. Coincidence?*

No, that setting affects the status line as well. If `disableAllHooks` ends up `true` outside managed settings once settings precedence has been applied, Claude Code runs only a `statusLine` that comes from managed settings. When managed settings define no `statusLine`, the status line is disabled, which is why yours went away.

To bring it back, remove the setting, or change it to `false` in the file that sets it:

```json
{
  "disableAllHooks": false
}
```